**Editing again won't restart a failed Linked billing review**

A developer whose new logo was rejected might try swapping it out to get a fresh look from Anthropic. On a Linked billing app (Claude Platform OAuth, beta) that doesn't start a review, and republishing isn't available either. The rejected edit isn't rolled back, and only people on the **Test users** list can make new connections. Asking Anthropic support for another review is the route forward. The Claude Console labels this state **Not approved**.